Each `thinking` block on Claude Fable 5.2 is bound to its prefix: the `system` prompt, the `tools`, and the messages preceding it. Sending the block back after any of the three has changed fails the prefix check, and the request gets a 400 error. A retry with an identical request body fails again. The rule requires no changes from those whose conversation history is managed by Claude Code, claude.ai, Claude Managed Agents, or the Claude Agent SDK.